Progress updates can take a moment to arrive in a stream. When you stream a Claude response from the Messages API with `thinking.display` set to `"updates"` (beta `thinking-display-updates-2026-08-18`), a pause of several seconds before one of them is normal. A progress update is the short note that Claude writes between tool calls, returned as its own thinking block ahead of the call it introduces.